**Checking my understanding: under sec-default, my Claude Code plugin can still read session info and engine state, it just can't tamper with what others read?**

That's right. The sec-default mod continues `session.info`, `session.redact` and `state.get` of a value under `engine` past the user tier, where your installed plugins run. No user hook rewrites what a caller reads of the session, its `dataRules` included. None sees a text handed in for masking or changes what comes back, and none rewrites the engine's mode, rules or other values. Your plugin still makes both session calls and still reads the engine's values. A plugin's own state values pass.